The pre-delivery quality checklist of the ip-clause-review skill, in Anthropic's claude-for-legal ip-legal plugin, covers how the memo is labeled. Citations must carry source tags showing where each came from, and no `verify` tags may be stripped. The tags of that kind are `[web search — verify]` and `[model knowledge — verify]`. The checklist also requires that the output be marked with the work-product header, which the skill takes from the `## Outputs` section of the practice profile CLAUDE.md.